A florist's ordering assistant gets delivery quotes through a tool that the shop's developer wrote. Her client runs the quote inline and stops listening until it finishes, so anything the agent does in the meantime goes unread.

In a Claude Managed Agents session (beta, header `managed-agents-2026-04-01`) with async tools, the agent can keep working while its tool calls run, and the client has to keep up. A request for one of the developer's custom tools arrives on the event stream as `agent.custom_tool_use`. If the call is allowed, the client does three things:

1. It starts the tool.
2. It keeps reading the stream while the tool runs.
3. It sends a `user.custom_tool_result` event when the tool completes.

The result can be sent while the session is `running`, so the finished quote doesn't need to wait for the agent to pause.